# Incident review: search queries typed into nothing

**System.** A Python agent on `claude-sonnet-5-5` searched a product catalog through the browser use tool (`browser_toolset_20260801`), a client toolset whose member tools the team's own executor runs against its browser.

**Symptom.** Some searches were submitted empty.

**Cause.** Claude returned three `tool_use` blocks in one assistant turn: `left_click` on the search box, `type` with the query, and `key` with `{"text": "Enter"}`. A turn with several member calls is a batch action. Its response shape is the same as parallel tool use, so the team had reused a dispatcher that started every block at once. Enter sometimes fired before the text was typed. Browser batches have to run sequentially, in the order the blocks appear.

**Second defect.** When the click failed, the dispatcher still ran the other two calls. The halt rule requires stopping at the first failure. The failed call reports the executor's own error text, and each later call gets `is_error: true` with fixed wording:

```json
{
  "type": "tool_result",
  "tool_use_id": "toolu_01Ez4kLb1nQ2vXo8sJ9pWm3c",
  "toolset_name": "browser",
  "is_error": true,
  "content": "Not executed: an earlier action in this turn failed."
}
```

**Fixes.**

1. Blocks now run in order and stop at the first error.
2. All results go back in a single `user` message, one `tool_result` for each `tool_use`, each echoing `toolset_name`. Successful actions return a short acknowledgment such as `Clicked element ref_3.`
3. The `key` result now adds a `browser_state` block with the tab's updated URL, because pressing Enter loads the results page.

**Alternative rejected.** Setting `disable_parallel_tool_use` to `true` in `tool_choice` limits Claude to at most one member call per turn. That setting suits an executor that can run only one call for each round trip. This executor can run several, and the team did not want the extra round trips.